A system that blocks payment when the PO, receipt and invoice disagree, flags or blocks duplicate invoices, or stops orders exceeding a credit limit is enforcing a control with no human intervention. Other cases include workflows that cannot proceed without required approvals, automated calculation of depreciation, amortization, interest and tax, prevention of conflicting roles, input validation through required fields, format checks and range checks, and automated reconciliation matching. Anthropic's audit-support skill, in the finance plugin, names this type automated controls.